**Before deleting a Claude account: what an export won't rescue**

A person planning to delete or close their Claude account might expect a data export to preserve everything they built. One category needs action beforehand. Links to it in an earlier export stop being usable once the account is gone, and it is missing from the export emailed when a personal account closes. That category is artifacts, so any worth keeping must be saved while the account is still open.